**I'm new to Bedrock and writing Python. How do I mark a long user prompt so Claude caches it?**

Add a cache point to the message. In Claude on Amazon Bedrock, a user message holds a `content` list of parts, and a cache point is one more part in that list. Place it after the text you want cached:

```python
user_message = {
  "role": "user",
  "content": [
    {"text": "..."},
    {"cachePoint": {"type": "default"}}
  ]
}
```

Replace the `...` with your long prompt. Order matters, since prompt caching stores Claude's work only for what comes before the `cachePoint` part. Everything ahead of the marker must add up to at least 1024 tokens to be cached, and a follow-up request reuses the work only when that content is identical.